# Three routes by which claude.ai connectors reach Claude Code

A claude.ai connector is a Model Context Protocol (MCP) server set up in claude.ai that gives Claude access to an outside tool. Claude Code can use these connectors, but they arrive differently depending on where the session runs, and the route decides which settings apply.

**Claude Code fetches them.** In terminal, VS Code, JetBrains and Agent SDK sessions, Claude Code retrieves the connectors from claude.ai itself. Its own connector settings and the managed MCP configuration govern them.

**The cloud host passes them in.** A cloud session receives its connectors from the host. Three things govern them: the claude.ai organization settings, whichever allowlist and denylist settings reach the session, and any `managed-mcp.json` on the host that runs it.

**The desktop app delivers them.** In the Claude desktop app's local and SSH sessions, the app hands connectors to Claude Code in-process. The controls here are `blocked` entries in the organization's connector tool controls and `disableClaudeAiConnectors` in managed settings. That setting needs Claude Desktop v6.6395.0 or later in these sessions, and some connectors that Anthropic adds with no sign-in, such as Claude Docs, stay on.

On top of these routes, an organization can mark individual connector tools as `ask` (approval needed) or `blocked` (withheld). Claude Code reads those per-tool controls at startup and enforces them locally. The exception is the desktop app's local and SSH sessions, where the app removes `blocked` tools before delivery and `ask` never reaches Claude Code. In the sessions where Claude Code does the fetching, running `/mcp` shows which setting applies to each tool on a connector.